Overnight, a news-digest pipeline summarizes hundreds of articles with Claude Fable 5.2 (`claude-fable-5-2`). Some mornings a few slots are blank because the model declined on policy grounds. The Go developer had expected another model to step in automatically.

That behavior exists on the Claude API as refusal fallbacks, but it is opt-in. Without fallbacks, a refused request simply stops. With server-side fallbacks configured, a policy decline is re-served by the named fallback model inside the same call, so the pipeline does not issue a second request itself.

In the Go SDK, opting in means calling `client.Beta.Messages.New` with a `Fallbacks` value and the `anthropic.AnthropicBetaServerSideFallback2026_07_01` beta. Code for `claude-fable-5-2` should include this by default. The server-side form is documented only for the Claude API and Claude Models on Google Cloud (Anthropic managed); other platforms use client-side middleware from `lib/betafallback`.